`Message` and `MessageParam` sit on opposite sides of a request in the Claude Go SDK. `Message` is what comes back, and its `Content` is made of `ContentBlockUnion` items. `MessageParam` is what goes out: the history is a `[]anthropic.MessageParam`, and the tool results you send are `anthropic.ContentBlockParamUnion` values. To carry a received reply into the history, `resp.ToParam()` does the whole conversion in a single call.

```go
messages := []anthropic.MessageParam{
    anthropic.NewUserMessage(anthropic.NewTextBlock("What is 2 + 3?")),
}
// resp is the Message from client.Messages.New
messages = append(messages, resp.ToParam())
toolResults := []anthropic.ContentBlockParamUnion{}
```